# Questions and answers: which Claude Code version brought which model, platform or integration?

**When could Claude Code first use Claude Sonnet 4.6?**
Support for Claude Sonnet 4.6 was added in version 2.1.45, released on February 17, 2026.

**Which model did fast mode become available for in February 2026?**
Opus 4.6. Release 2.1.36 (February 7, 2026) announced fast mode for that model.

**Could fast mode be seen in telemetry?**
Yes, from 2.1.41 (February 13, 2026). OTel (OpenTelemetry) events and trace spans gained a `speed` attribute in that release for fast mode visibility.

**Was there a native build for Windows on ARM?**
Native binary support for Windows ARM64, identified as win32-arm64, shipped in 2.1.41.

**What else in 2.1.41 affected how Claude Code is launched?**
It introduced a guard against starting Claude Code from inside another Claude Code session.

**At what point did claude.ai connectors work in Claude Code?**
The February 18, 2026 release numbered 2.1.46 added support for using claude.ai MCP connectors in Claude Code. MCP is the open standard that connects Claude to external tools.

**How did SDK consumers gain access to rate limit status?**
Two types, `SDKRateLimitInfo` and `SDKRateLimitEvent`, joined the SDK in 2.1.45. Through them a consumer could receive status updates that include utilization, reset times and overage information.

**What is the lowest version that has everything on this page?**
Version 2.1.46, the latest release named above. Running `claude --version` shows the version that is installed.